# Worked example: moving a Claude Haiku 4.5 ticket pipeline to Claude Sonnet 5.6

A Python service labels and summarizes support tickets through the Messages API. On Claude Haiku 4.5 it set `temperature` and ended requests with a prefill, an assistant turn written by the code for the model to continue. Claude Sonnet 5.6 rejects both.

**Sampling.** The team first reset `temperature` to its default. That passes on API versions before `2026-10-21`, where the 400 error appears only for a non-default value or for `temperature` combined with `top_p`. On other versions, Claude Sonnet 5.6 rejects any body containing `temperature`, `top_p` or `top_k`. The team removed the parameter and described the desired behavior in the prompt.

**Prefills.** Each one was replaced according to its purpose. The ticket label became a tool with an enum field, an option for classification. The JSON summary moved to structured outputs, which take a schema for the response. A prefill that skipped introductions became a system-prompt request for a direct answer. One that headed off unwanted refusals became clear instructions in the user message. Context reminders went into the user turn, and so did continuations:

```python
client.messages.create(
    model="claude-sonnet-5-6",
    max_tokens=16000,
    output_config={"effort": "medium"},
    messages=[
        {
            "role": "user",
            "content": f"Your previous response was interrupted and ended with `{previous_response}`. Continue from where you left off.",
        }
    ],
)
```

**Error handling.** With structured outputs in place, the team installed the latest SDK version. They caught the JSON error that `client.messages.parse()` can raise, which applies in TypeScript as well as Python. They also added retries for 429 and 529 errors, which the API can return when it compiles a JSON output schema.